**Q: When did `execution_identity` show up for Managed Agents agents in Anthropic's TypeScript package for Bedrock? I figured it was one of the 1.x releases.**

It arrived before 1.0. Version 0.35.0 of Anthropic's TypeScript Bedrock SDK (`@anthropic-ai/bedrock-sdk`), dated 2026-10-14, added `execution_identity` to Managed Agents agents. That was the same release that introduced native OpenTelemetry tracing. The 1.x item you may be remembering is a separate one: version 1.2.0 (2026-12-01) added support for Claude Managed Agents on Amazon Bedrock. For `execution_identity` itself, the version and date to note are 0.35.0 and 2026-10-14.